A Claude Haiku 5.5 refusal comes without fallback credit. A refusal is the response that ends with `stop_reason` set to `refusal` when a safety classifier declines a request. Fallback credit is what custom retry code redeems so that resending the request to another model doesn't mean paying for a second cache write. Code that retries requests refused by Claude Haiku 5.5 therefore has no credit to redeem.